**Q: When I read a Bedrock agent with Terraform, what can I see about its glob, grep and read tools?**

Two things per tool. In the Anthropic Terraform provider (public beta), the `anthropic_beta_bedrock_agent` data source describes a Managed Agents agent on Amazon Bedrock. Under `tools.agent_toolset_20260401.configs`, the `glob`, `grep` and `read` configs share an identical shape with exactly two attributes:

- `enabled` (Boolean)
- `permission_policy` (Attributes), described as the permission policy for tool execution

Both are read-only, so the data source reports them and you do not set them there. The `read` config, for example, has `enabled` and `permission_policy` and nothing else, and the same holds for `glob` and for `grep`.